Strip-and-retry is the one-time recovery from the Claude API 400 `Invalid signature in thinking block`, which edited history causes on Claude Fable 5.2, Mythos 5.2, Opus 5.6 and Sonnet 5.6 (every account) and on Claude Fable 5.1, Mythos 5.1, Opus 5.5, Sonnet 5.5 and Haiku 5.5 (preserved thinking). It removes the named thinking block and all later ones, keeping text and tool calls. Every thinking block goes if the history has `role: "system"` messages or two consecutive same-role messages. The alternative, `prefix_mismatch_behavior: "drop_block"`, requires thinking on, which excludes Claude Sonnet 5.5's `between_tools`.